Tool arguments inside `input` should always be scanned by an Inference hooks AI security server, however unfamiliar their names, because they aren't part of the protocol. Unfamiliar protocol elements get the opposite treatment. A message with a `role` besides `user` or `assistant`, a label or content block of unknown `type`, a new `source.application`, an extra `metadata` key or any other unknown field is passed over without rejecting the request. These are the forward compatibility rules that let Anthropic extend this Claude Enterprise feature without breaking correctly written servers.